On a laptop, the dev server for a construction bid estimator picks a different free port on each start. The engineer keeps registering one return address per port for the Claude approval flow and is running out of room.

An app in Claude Platform OAuth (a beta service) can register up to 10 redirect URIs, the addresses where the browser returns after approval. Each `redirect_uri` in a request must match a registered URI exactly, with no wildcard or prefix matching. Local development gets the single exception: a URI registered with an asterisk as the port matches any port.

```
http://localhost:*/callback
```

That one entry replaces all the per-port entries. The asterisk stands for the port of a local-development URI and nothing else, so each deployed address, such as `https://bids.example.com/callback`, still needs its own exact registration within the limit of 10.